**Q: Do I have to maintain two profiles in Claude Desktop on 3P, one for the Claude tab and another written in Claude Code settings for the Code tab?**

One profile is enough, and both the Claude and Code tabs honor it. When Claude Desktop on third-party (3P) starts a Code session, it translates your configuration keys into the equivalent Claude Code settings and passes them to the session.

Each key arrives in one of two ways. "Always applied" keys, such as the inference provider and models, go directly to the Claude Code process. Keys "applied as managed policy", such as the sandbox's folder and network limits, are supplied as policy that Claude Code's own managed settings can replace.